**Go SDK worker, wrapped MCP server stops responding, no client timeout. How long until the agent gets an error?**

It takes 325 seconds. For a self-hosted worker built with the Go SDK in Claude Managed Agents (beta), the fallback that ends a hung call to a wrapped MCP server is the worker's own tool call limit. When your MCP client has no timeout, the hung call becomes an error tool result only when that limit fires.

Python workers rely on the same limit and wait the same 325 seconds. If more than five minutes is too long for your Go worker to wait on an unresponsive MCP server, give the MCP client a shorter timeout.